Where should a developer turn when an older Claude API integration still passes `httpx` objects to the `anthropic` Python SDK, which has been built on `httpx2` since version 1.0? Two resources address code of that era. One is written guidance: the v1 migration guide in the GitHub repository `anthropics/anthropic-sdk-python`. The other is a command, `/claude-api upgrade python`.